Resending a conversation in full, with no `thread` in the request, gets a Claude Messages API call past one specific rejection. Organizations with zero data retention (Legacy ZDR or the beta EFS ZDR) can meet it, because the API blocks some, though not all, of their requests that use message threads. Other ZDR-eligible features stay unaffected by thread use. The rejection arrives with status `400` and the error `thread_unsupported_request`.